A plant can get assets, work orders and maintenance history in real time with nothing built, though it should not count on work orders being closed out through the connection, since write scope for that is not publicly confirmed. The expected workflow has `breakdown-diagnosis` draft an update for the technician to apply instead of changing the ticket. Anthropic's Claude for Manufacturing plugin describes this case in its `custom-connector` skill as a Tier 1 (vendor MCP) finding for a system outside the plugin's four supported connectors: the hosted MCP published by Limble.